**Shipping product access and workflows to Claude users**

Developers who want to give Claude users access to a product, teach Claude a workflow, or add named actions, delegated specialists, or interactive UI put those pieces into one kind of package. Access comes from an MCP connector, workflow guidance from skills, and the rest from commands, agents, and UI shown by the connector. That package is called a plugin. It doesn't need every piece, since a connector-only or skills-only plugin already counts as finished.